**Q: I manage Claude Code for our company and want our own guard plugin to run first. If I define `prependPlugins` in managed settings, I have to list sec-default myself or it won't be there, correct?**

Correct. Once managed settings define `prependPlugins`, that list is the whole prepend tier, the organization's tier above the plugins a person installs. You name the built-in security mod as `sec-default@builtin` at the position you want, or you leave it out. This example uses a made-up plugin name and puts that plugin ahead of sec-default:

```
"prependPlugins": ["acme-guard@acme-tools", "sec-default@builtin"]
```

One exception applies to leaving it out. A Cowork cloud session that asks its organization for its managed settings seats sec-default by default, and a list that omits it does not unseat it there.